# How to set up a Python MCP server project on macOS or Linux

These steps prepare a project for a Model Context Protocol (MCP) server in Python, following the weather example in the MCP "Build an MCP server" tutorial (docs version 2026-07-28).

**1. Check the version requirements.** Python 3.11 or higher has to be installed, and the Python MCP SDK must be version 2.4.0 or higher.

**2. Install `uv`,** the command-line tool used here to create the project, its virtual environment and its dependencies:

```bash
curl -LsSf https://astral.sh/uv/install.sh | sh
```

**3. Restart the terminal.** The restart makes sure that the new `uv` command gets picked up before it is used.

**4. Create the project and activate a virtual environment:**

```bash
uv init weather
cd weather
uv venv
source .venv/bin/activate
```

**5. Add the SDK and create the server file:**

```bash
uv add "mcp[cli]"
touch weather.py
```

The macOS/Linux command puts `mcp[cli]` in quotes. On Windows it is written `uv add mcp[cli]`, and the environment is activated with `.venv\Scripts\activate`.

**6. Skip separate installs of the HTTP client and the schema library.** The weather server imports both `httpx2` and `pydantic`, yet neither appears in the install command. The SDK depends on `httpx2` as its own HTTP client and uses `pydantic` for schemas, so adding `mcp` has already brought in both. These lines can go straight into `weather.py`:

```python
import httpx2
from pydantic import BaseModel, Field
```